Someone who wants to build a Plotly Dash app and deploy it while talking with Claude can find a plugin for that job in the Claude marketplace. Its listing sums up the purpose in one line: "Build and deploy Plotly Dash apps to Plotly Cloud from a conversation with Claude." The plugin is called Plotly Cloud, and its page, which carries an "Add to Claude" link, is claude.com/marketplace/plugins/plotly-cloud.